**Safety Case and Transcript storage setting**

**Safety Case and Transcript storage** is a Claude Console workspace setting in Enterprise Frontier Safeguards (EFS, in beta) that names the customer-owned bucket receiving Transcripts and Safety Cases. On Claude Platform on AWS, you select your bucket here in addition to selecting it under **Sealed Safety Data storage**. On Claude Platform, the setting is optional, and you can select your bucket if it can receive Transcripts and Safety Cases. When no bucket is selected there, your team gets Safety Cases only if the organization has access to the Safety Cases API.